A Claude Code session that ended twenty minutes ago won't yet show up in an organization's programmatic usage report. The absence is expected: anything newer than 1 hour is held out of responses, so that a client paging through records gets consistent results. Activity normally becomes available within 1 hour of finishing. This is the freshness behavior of the Claude Code Analytics API, the Admin API endpoint that aggregates Claude Code usage by day.